# Design note: getting CI failures to Claude Code

**Goal.** When a build fails, Claude Code should learn about it in the developer's local debugging session.

**Option 1: a standard MCP server.** Claude queries such a server during a task or subscribes to its events. This is the right tool for on-demand reading or querying of the CI system.

**Option 2: a session-scoped scheduled task.** Scheduled tasks poll on a timer. They are the choice when timed checks are wanted in place of reactions to pushed events.

**Option 3: a channel acting as a webhook receiver.** A channel is an MCP server that pushes events into a running local session. A webhook from CI lands where Claude already has the files open and remembers what was being debugged. The same pattern covers an error tracker, a deploy pipeline or another external service.

**Decision.** Option 3, because the failure should be pushed into the session that holds the debugging context.

**Consequences.** The research preview includes Telegram, Discord and iMessage plugins, and a system without a plugin needs a channel that we build ourselves. During the preview, `--channels` accepts only plugins on the effective allowlist, so testing uses `--dangerously-load-development-channels` with the `plugin:<name>@<marketplace>` or `server:<name>` form. Events arrive only while the session is open.

**Constraints.** Channels need claude.ai or Console API key authentication and feature-flag fetching on. They are unavailable on Amazon Bedrock, Google Cloud's Agent Platform and Microsoft Foundry, and Team and Enterprise organizations must enable them. The `--channels` syntax and protocol contract may change based on feedback.